**Q: With matter workspaces turned on, does the claude-for-legal PIA skill keep each matter's files separate?**

Yes, with one configurable exception. When matter workspaces are enabled in the privacy-legal plugin (anthropics/claude-for-legal), the `pia-generation` skill, which drafts Privacy Impact Assessments, tells Claude to load the active matter's `matter.md` for matter-specific context and overrides. Outputs are to be written to that matter's folder:

```
~/.claude/plugins/config/claude-for-legal/privacy-legal/matters/<matter-slug>/
```

The skill also instructs Claude never to read another matter's files unless `Cross-matter context` is `on`. These rules apply only when matter workspaces are enabled. The default for in-house users is disabled, in which case the skill uses practice-level context.